An auditor reading a dashboard of balance mismatches sees figures like "+$1.250M" and "−$4.20K" beside balance columns with no signs at all. He wants to know which display rules produced them.

They follow the conventions of the `tres-recon-gaps` skill in the TRES Finance plugin for Claude Code. Fiat values appear as "$X.XXXM" from $1M, as "$X.XXK" from $1K, and as "$X.XX" below $1K. Token quantities appear as "X.XXXB" from 1B, "X.XXXM" from 1M and "X.XXXK" from 1K. Below 1K, they show up to 6 significant figures with trailing zeros trimmed.

Signs mark a gap's direction. A positive gap, where the ledger has more than on-chain, gets a "+" prefix. A negative gap gets a true minus sign, "−", rather than a hyphen. Absolute values, such as the on-chain balance and the calculated balance, carry no sign.